`client.messages.create`, the regular message method of the Anthropic Ruby SDK, also handles questions about files uploaded to the Claude Files API. One user message carries two content blocks: a `document` block naming the file by ID and a `text` block with the instruction.

```ruby
message = client.messages.create(
  model: :"claude-opus-5-6",
  max_tokens: 16000,
  messages: [{
    role: "user",
    content: [
      { type: "document", source: { type: "file", file_id: file.id } },
      { type: "text", text: "Summarize this document." }
    ]
  }]
)
```

`file` is the result of an earlier `client.files.upload`. No beta header is required, given SDK 1.64.0 or later.